The Compliance API Activity Feed is the delivery channel for Access Transparency, the Claude Platform feature that records views of covered content by Anthropic personnel. Its `anthropic_access` activities show up in the feed an organization already has, under the Compliance Access Key it already holds. Audit, export and SIEM (security information and event management) integrations built for the Compliance API continue to apply. Where the Compliance API is off, the organization must first turn it on and create a key.